**Seconds versus minutes in RAG evaluation**

Six seconds or roughly eight minutes: that was the gap between two evaluations of the same 100 questions in a recorded retrieval augmented generation (RAG) run. The slow one spent around 5 seconds on each question, producing an answer with Claude 3 Haiku and then grading it with Claude 3.5 Sonnet; its total of about 8 minutes was a progress-bar estimate. The quick one scored only the retrieved chunks. Running everything in full may also hit rate limits, depending on usage tier. These are the end-to-end and retrieval evaluations in the Claude Cookbook's RAG guide of July 2, 2024.